Both requests of a two-request batch still count as in flight at the moment that the example cancel call on Claude's Message Batches API returns: `request_counts` has `"processing": 2` and `"canceled": 0`. The signs that the call took effect are elsewhere, in `"processing_status": "canceling"` and `"cancel_initiated_at": "2024-09-24T18:39:03.114875Z"`. The batch has not ended yet, and the reply shows `"ended_at": null` and `"results_url": null`. All of these fields belong to the returned object, whose `type` is `message_batch`.